Nobody on Kwame's web team can start Claude Code this morning. As team lead he has checked the network and had everyone sign in again, yet each screen shows `none of the settings the server returned could be applied as written`.

This cause points at the settings themselves. The organization requires its settings to load before a Claude Code session can start, including its server-managed settings, which an administrator maintains on the server. The server returned settings, but Claude Code could apply none of them as written. Kwame should send the message to the organization's administrator and ask for the server-managed settings to be corrected. After that correction, the developers retry. Scripts that use non-interactive mode or background sessions exit with status 1 on this message, so they need to be run again.